Which setting turns on protection against huge command output, and does it need a tokenizer? A developer at a seed-catalog company asks both questions while building an agent that searches decades of planting-trial files with `grep` and also queries a supplier's tool server.

There is no setting to find. Claude Managed Agents offloads large tool outputs with no configuration: the result is saved to a file in the sandbox, and the agent gets a truncated preview plus the path, which it can `read` in full. The behavior covers built-in agent tools such as `grep` and `bash` as well as MCP (Model Context Protocol) tools, so both of this agent's data routes are handled.

A tokenizer is unnecessary too. The trigger is more than 100,000 characters, and the figure of roughly 25,000 tokens is only an approximate equivalent. To predict whether a result will be offloaded, count its characters.